# Questions about deployment mode and enforcement in Claude Desktop

**How do I make a Claude Desktop device ignore the Enterprise Admin Console?**
Set `deploymentMode` in the device's managed profile. Use `3p` when the profile specifies what the app connects to, and `1p` when the profile leaves the device on standard Claude Desktop. If the device runs a version older than 4.16336.0, add `disableDeploymentModeChooser` as well.

**What happens to a device that is already on a console configuration?**
It leaves that configuration the next time the app launches.

**Users keep choosing Not now at the Switch and restart prompt. Should I add those keys?**
No. The prompt offers to move a user into your admin console organization when they also belong to an organization that doesn't use the console. On a device that uses the console, and whose profile sets only app-behavior keys, `deploymentMode` (`3p` or `1p`) or `disableDeploymentModeChooser` set to `true` makes the profile the device's whole configuration. The device then stops using the console. Leave the profile untouched and require users to switch: turn on **Require this organization in Claude Desktop** under **Desktop sign-in** at **Organization settings > Desktop 3P > Connection**.

**Does adding `forceLoginOrgUUID` to such a profile matter too?**
Yes. In an app-behavior-only profile on a device that uses the console, that key also changes which settings apply.

**Can I control access to my inference provider regardless of the device's configuration?**
Yes. Use the provider's own access policies to decide who can send it model requests. Those policies cover requests from any app or configuration.